A recent synchronization timestamp on a plugin marketplace does not mean that the synchronization succeeded, because failed attempts also set the finish time. The value may even be the marketplace's creation time, when a repository is connected but has not synchronized yet. Marketplaces that are not synchronized show `null`. In the Plugins API for Claude Enterprise organizations, this timestamp is the `last_sync_ended_at` field of the `plugin_marketplace` object.